**Q: I came across something called Haloo Trademark Clearance while browsing the Claude marketplace. What is it for?**

Haloo Trademark Clearance is a listing in the Claude marketplace that connects Claude to Haloo for trademark clearance workflows. Trademark clearance means searching existing marks for conflicts with a name you want to use. The listing's tagline is "Full trademark clearance search, direct in Claude." In practice, you add it to Claude and then carry out the clearance work in the conversation itself. You can ask Claude to run a clearance search on a new brand name, to propose other names if conflicts turn up, or to draft a trademark application based on the results.